`sentry/queue/` holds the unsent crash reports of Claude Desktop on third-party (3P), and the `.dmp` files under `Crashpad/`, `Crashpad-local/`, and `Crashpad-log/` are its crash dumps. All four folders sit in the application-data directory, where the app keeps its local data. Clearing them takes two steps in order. First quit Claude Desktop. Then delete `sentry/queue/` itself, and delete the `.dmp` files under the three Crashpad folders.